Priya is building a small panel app that runs inside Zoom for her tutoring business. She wrote handlers to react when students arrive, and she wants to know where in her startup code they belong and whether the app has to declare them anywhere.

The Zoom Apps SDK events reference, part of the zoom-apps-sdk skill in the partner-built Zoom plugin (anthropics/knowledge-work-plugins on GitHub), marks two rules as important. First, event listeners must be registered only after a successful `zoomSdk.config()` call. Second, each event must be listed in the `capabilities` array passed to that call.

Priya therefore awaits the configuration, names the event in it, and attaches the listener afterward:

```javascript
await zoomSdk.config({
  capabilities: ['onParticipantChange'],
  version: '0.16'
});

zoomSdk.addEventListener('onParticipantChange', (event) => {
  const { participants, action } = event;
});
```